Yuki maintains a script that measures prompt sizes for clients who reach Claude in different ways. Her config file has one model string shared by every destination, and she is about to add a client on Amazon Bedrock.

A single string will not match all three platforms, because the `model` value in a `count_tokens` request is written differently on Bedrock. There, Claude Opus 5.5 takes an `anthropic.` prefix, whereas the other two use the bare ID:

| Platform | `model` value |
|---|---|
| Amazon Bedrock | `anthropic.claude-opus-5-5` |
| Claude API | `claude-opus-5-5` |
| Claude Platform on AWS | `claude-opus-5-5` |

The easy slip is to prefix both AWS options, but Claude Platform on AWS keeps the same plain ID as the Claude API. Yuki stores the model ID per destination and adds the prefix only in the Bedrock entry.